**Two bugs in my Zoom web app: 1080p fails while 720p is fine, and HD disappears after we deploy. Same root cause?**

They are separate problems in the troubleshooting table of the Zoom plugin's HD video resolution guide. When 720p works and 1080p doesn't, the guide attributes it to the rule that only one 1080p stream is allowed, so check your concurrent streams. When HD works in development but not in production, the listed cause is different CORS headers between the two environments, and the fix is to verify the headers that production sends. The first is a matter of stream counts, and the second is server configuration.